**Q: We agreed to cut our Claude eval down for the tuning rounds. I'd keep the longest, hardest-looking cases. Is there a better way to pick?**

A: Yes, let the baseline data choose. Look at how much each case's result varies across its repeated runs (reps) in the baseline, which is its cross-rep variance. Rank the cases by that variance and keep the top K. Those are the discriminating cases, and the hill-climb rounds on your Claude-powered app run on them.

Trimming adds an obligation at the end. Once a winning configuration emerges, run the full set of cases on both the baseline and the winner. The hill-climb isn't finished until that confirming run is done.